**Q: Most of our customers pay for their own Claude requests through Linked billing. I figured that traffic is invisible to us outside the Console. Can our server read it?**

Your server can read it. The Usage and Cost Analytics API reports usage for each user profile, the record in your organization that you created to link a customer. It counts the same two kinds of traffic as the User profiles page in the Claude Console: requests that you pay for and requests that the customer pays for.

A profile's usage figures therefore aren't limited to what you were charged for, and you shouldn't read them as your bill. Call the API with an Admin API credential. Linked billing is part of Claude Platform OAuth, a Beta Service, so endpoints and behavior can change during the beta.